**New to this. The OpenTelemetry settings page in the Claude Console says one of my destinations is "Failing" and another is "Disabled", with no explanation. How do I find out what went wrong?**

Hover over the state in the **Delivery** column. A destination is an OTLP endpoint that the Claude API sends spans to, and this column reports its state. For **Failing**, the hover text shows the last delivery error. For **Disabled**, it shows the reason that the destination isn't receiving spans.

The API disables a destination when the endpoint sends a `3xx` redirect or when all deliveries fail for 24 hours. The state shown in the column can lag by up to a minute.